**Finding out why connectors are missing from a cloud session**

A user in a Claude Code cloud session on a self-hosted runner notices that their claude.ai connectors are absent, and nothing on screen explains it. The names of the dropped servers appear in a warning that Claude Code writes to stderr, which the runner captures in its logs at `debug` level. The cause is a readable, parseable `managed-mcp.json` on the host. With that administrator file present, connectors and other servers the cloud host supplies via `--mcp-config` are left out, with a few exceptions.